**Closing a stream early without keeping the turn**

Normally, when a stream on a Claude message thread (beta) ends partway through a response, the SDK thread helper retains the finished blocks and the text that arrived. One early exit works otherwise. If the application quits reading after it has seen the refusal stop reason, the turn is discarded and the next one begins a new thread. What decides this is whether the stream had already shown `stop_reason: "refusal"`, in which case the helper applies its refusal handling.